**Q: Users can enable plugins in my app while a chat with Claude is underway. Do I have to restart the conversation to expose the plugin's tools?**

No restart is needed. On a model with preserved thinking, such as Claude Opus 5.5, append a system message (a `role: "system"` entry in `messages`) that holds a `tool_addition` block, and send the request with the beta header for your case. To take a tool away, do the same with a `tool_removal` block. The approach also applies when an MCP server connects mid-conversation.

The `tools` parameter itself stays the same on every request. Editing a non-deferred tool there would invalidate the thinking already in the conversation, which fails the prefix check and can produce a 400 error. Once appended, the system message remains in the history for later requests.